**Stopping Code sessions from sending Auto mode review details**

Session details such as folder paths and a user name accompany each Auto mode review request that Claude Desktop on 3P sends to the model provider. An administrator who blocks those requests in Code sessions with a variable needs a different control ahead of February 16, 2027: turning off **Allow Auto mode** (`autoModeEnabled`). After Claude Code's built-in safety check ends that day, sessions request the provider's review even when `0` is the value of `CLAUDE_CODE_AUTO_MODE_SERVER`.